Every question sent from Father Declan's parish website begins with the same pasted paragraph. The volunteer who built the page glued "You are a helpful assistant for our parish hall bookings" onto the front of each visitor's message, and the instructions now mix with what visitors type.

Those instructions belong in a system prompt, which is a way of providing context and instructions to Claude, such as a particular goal or role. In the Claude Messages API (`POST /v1/messages`), the optional top-level `system` parameter holds it, either as a string or as an array of text blocks. The volunteer moves the paragraph there as a string:

```json
{
  "model": "claude-sonnet-5-6",
  "max_tokens": 500,
  "system": "You help visitors with parish hall bookings.",
  "messages": [{"role": "user", "content": "Is the hall free on Saturdays?"}]
}
```

The `user` message now contains only the visitor's own words.